*Lenz v. Universal Music Corp.*, 801 F.3d 1126 (9th Cir. 2015), is the case on which the ip-legal takedown skill in Anthropic's claude-for-legal repository bases its fair-use gate. As the skill describes it, *Lenz* requires a copyright holder to consider fair use before sending a DMCA takedown, even if the conclusion is "not fair use." The skill does not treat this step as a judgment about fair use. It treats it as a consideration step that the sender must take and can prove they took.